A gym franchise's membership file lists one member as 212 years old, and the operations manager wonders how many other entries are wrong without looking empty. The `/explore-data` skill in Anthropic's knowledge-work-plugins data analyst plugin lists five red flags that suggest accuracy issues:

- **Placeholder values** such as 0, -1, 999999, "N/A", "TBD", "test" or "xxx".
- **Default values**, seen as a suspiciously high frequency of a single value.
- **Stale data**, where updated_at shows no recent changes in an active system.
- **Impossible values**, such as ages > 150, dates in the far future, or negative durations.
- **Round number bias**, where all values end in 0 or 5, which suggests estimation rather than measurement.

The 212-year-old member falls under impossible values. These are indicators rather than proof; the skill describes its quality flags as heuristic, each worth a quick look though not always a real problem.